Hannah, a product manager, is reviewing test results for a documentation assistant. One reply sounds sensible to her, yet the automated grader failed it, and she suspects a bug.

The same pattern appears in the Claude Cookbook guide "Retrieval augmented generation" (July 2, 2024), where Claude 3.5 Sonnet judged answers generated by Claude 3 Haiku against a reference called the Correct Answer. In that recorded end-to-end evaluation, an answer was marked incorrect when it missed the Correct Answer's key point, even if its content may have been valid. One answer named resource efficiency and cost-effectiveness as the advantage of prompt engineering. The judge allowed that these may be valid benefits but returned `<is_correct>false</is_correct>`, because the expected point was adapting a model through context in the prompt. Hannah should read the judge's explanation and check which key point the reply left out.